**Q: I think I found a problem in the Claude Cookbooks repo on GitHub. Is there anything I'm supposed to do before filing an issue?**

Yes, three things. The repository (anthropics/claude-cookbooks) has an Issue & Contribution Guidelines file at `.github/ISSUE_GUIDELINES.md`, and it asks for these steps before you open an issue:

1. Search the existing issues, because your question or bug may already be reported.
2. Check the Claude Documentation at docs.claude.com, which answers many questions.
3. Review CONTRIBUTING.md, the file that holds development setup and contribution guidelines.

Those three checks come first, ahead of writing up a bug report, a cookbook proposal or a question.